The Claude Code ZDR documentation, at https://code.claude.com/docs/en/zero-data-retention, applies to Claude Enterprise organizations only. It describes the zero data retention (ZDR) offering for Claude Code on Claude Enterprise, which is separate from the legacy zero data retention (Legacy ZDR) arrangement. Legacy ZDR does not cover Claude Code on Claude Enterprise. The separate offering is open only to qualified Claude Enterprise accounts, and Anthropic has to enable it separately.